Writing a coding assistant for Linux, Aisha wants to show users a different hint depending on why a restricted command could not be prepared. Her first idea is to search the error text for keywords.

Anthropic Sandbox Runtime (srt) offers a better handle. Its wrap-time refusals on Linux, such as a profile past bubblewrap's argument limit, are thrown as a `LinuxSandboxProfileError`, exported from the root of the `@anthropic-ai/sandbox-runtime` package. The error carries a `LinuxSandboxProfileErrorCode` on `.code`, and callers should branch on `.code` rather than on the message.

These errors generally mean that the configuration expands to a profile this host cannot run. Two codes are exceptions: `command_too_long` and `nul_in_path` also fire on what the embedding program passed in. For those, Aisha should check her own program's input as well as the user's settings.